**Recommended values for a finite `refreshBefore`**

For a finite `refreshBefore`, the expiry a server grants to a webhook subscription, the MCP Events Extension proposal (SEP-3415, 2026-10-05) recommends a range from a few minutes up to about a day. The trade-off is asymmetric. Refresh traffic scales as O(1/TTL) and is negligible at any reasonable value, whereas subscription storage and slower reclamation of abandoned subscriptions scale as O(TTL). The range is guidance about sensible defaults and not a ceiling, so a client may suggest more in `ttlMs` and a server MAY honor it.